**Q: What does `*` do in `builtinBrowserBlockedDomains`? Same syntax as the egress list?**

Its effect depends on `builtinBrowserDefaultDomainPolicy`, the key that sets whether Claude may open sites in the built-in browser by default in Claude Desktop on 3P (third-party deployments). Under the `allow` policy, a `*` in the blocked list shuts Claude out of every external site. Under `block`, the same `*` does nothing.

```json
{
  "builtinBrowserDefaultDomainPolicy": "allow",
  "builtinBrowserBlockedDomains": ["*"]
}
```

The syntax is close to the egress list but not identical. Blocked entries use the format of the plain entries in `allowedEgressHosts`, without `$packageManagers`. An entry such as `example.com` also blocks `www.example.com`, and it reaches no other subdomain.